The Airwallex plugin for Claude includes three card tools in its marketplace tool list: one named for creating a card, one for creating a cardholder and one for activating a card. The list also holds a tool named for creating a payment link. The exact identifiers are:

```
create_card
create_cardholder
activate_card
create_payment_link
```